# Letter to a new administrator: the Anthropic emails you'll start getting

Welcome. Your `admin` role in our Claude API organization lets you manage encryption keys, so Anthropic will usually email you in two situations.

The first involves our customer-managed encryption keys (CMEK). You'll typically hear when a key fails or recovers. A failure email names workspaces that our key management service (KMS) recently refused, but please don't treat the list as complete. The matching webhook events, `external_key.failed` and `external_key.recovered`, won't fill the gap: they name no workspace at all, because one key can serve several. For the full set, list our workspaces with `include_default=true` and pick out those whose `external_key_id` holds the key's ID.

The second involves customer-owned storage, the buckets that the Admin API calls External Storage. Failure and recovery emails for buckets go to the same kind of role, and receiving them doesn't require having a key. Our endpoint for organization webhooks (a beta feature) also gets `external_storage.failed` when a bucket fails Anthropic's daily check and `external_storage.recovered` when it passes again after that failure event. The check looks at buckets that a workspace uses for Sealed Safety Data and at buckets in the `draining` status, which workspaces have stopped using. For a bucket that receives only Transcripts and Safety Cases, we don't rely on these events.

You asked whether we could fire a sample event so that you can see one. We can't: neither family has a test event. A key event starts only when our KMS really refuses Anthropic, and a storage event starts only from the daily check. Any of these events that reaches our endpoint therefore reflects a real refusal, check, or recovery.